**I've enabled the `compact_20260112` edit on the tool runner in the `anthropic` Python SDK. Is the config change all there is, or does my conversation-history code need attention too?**

That depends on whether your code rebuilds `messages` itself. Server-side compaction (the `compact_20260112` edit under `context_management`, with `betas=["compact-2026-01-12"]`) puts compaction blocks in a message's content. If a loop around `client.beta.messages.tool_runner()` reassembles the `messages` list, it must append the full `message.content`, with those compaction blocks included.

Look for any step that filters the content or extracts just the text before storing a turn, because such a step drops the compaction blocks. This check matters most when you migrate from `compaction_control`, the client-side compaction argument that SDK 1.x removed.